# Component topics and page-level topics compared

The design-playground template belongs to the playground skill of the Playground plugin, found in the GitHub repository anthropics/claude-plugins-official. A playground is an interactive HTML file with controls, a live preview and a prompt to copy, and this template applies when the subject is a visual design decision: components, layouts, spacing, color, typography, animation or responsive behavior. Its seven example topics can be sorted by scale.

| Scale | Topic | What it covers |
|---|---|---|
| Component | Button style explorer | radius, padding, weight, hover/active states |
| Component | Card component | shadow depth, radius, content layout, image |
| Component | Modal/dialog | width, overlay opacity, entry animation, corner radius |
| Page or system | Layout builder | sidebar width, content max-width, header height, grid |
| Page or system | Typography scale | base size, ratio, line heights across h1-body-caption |
| Page or system | Color palette generator | primary hue, with secondary/accent/surface derived |
| Page or system | Dashboard density | airy → compact slider that scales everything proportionally |

Each component topic concerns a single element, and all three include a radius setting. The other four reach across a page or a system of styles. In the palette generator the user picks a hue and further colors are derived, while in dashboard density a single slider moves everything together.

Two of the template's control types address page-wide questions. Layout structure is chosen with clickable cards, for instance sidebar-left / top-nav / no-nav. Responsive behavior is explored with a viewport-width slider, so that the user sees a grid reflow as it reaches breakpoints.